The iMessage channel plugin for Claude Code, published in the GitHub repository anthropics/claude-plugins-official, reads the Mac's Messages database directly from `~/Library/Messages/chat.db`. Because it works from that database, every text sent to the Mac arrives at the plugin's access gate, whichever contact sent it and whichever chat it belongs to. The gate is the plugin's access control step, and its job is to select which of those conversations the assistant should see.